**Briefing: the last pass before finalizing a Python MCP server**

*Subject.* The Python MCP Server Implementation Guide, a reference file of the mcp-builder skill in Anthropic's anthropics/skills repository, ends with a Quality Checklist for MCP (Model Context Protocol) servers written in Python.

*When it is used.* A developer works through it before finalizing the implementation.

*Its order.* Strategic Design comes first. Implementation Quality, Tool Configuration, Advanced Features (where applicable) and Code Quality follow, and Testing closes the list.

*Reading the file.* Among the Code Quality items, three concern the basics of the Python file. It includes proper imports, Pydantic imports among them. Type hints appear throughout the code. Constants sit at module level and are named in UPPER_CASE.

*Running the server.* The Testing group begins with a command that must run successfully:

```
python your_server.py --help
```

Three more checks follow it: all imports resolve correctly, sample tool calls work as expected, and error scenarios are handled gracefully.

*Topics that appear twice.* Imports are checked once as written code under Code Quality and again under Testing, where they must resolve. Errors are treated the same way. Implementation Quality requires error handling around every external call and asks that messages be "clear, actionable, and educational", while Testing checks how the server handles error scenarios.